A data analyst building a monthly dashboard sees occasional empty values in some claude.ai columns, and his stakeholders ask whether the monthly numbers are precise. He pulls data from `GET /v1/organizations/analytics/users`, the Claude Enterprise analytics endpoint that requires an API key with the `read:analytics` scope.

Both observations have a documented cause. When he sends `starting_date` instead of `date`, the endpoint works in date-range mode and rolls each row up over the window. In that mode six `chat_metrics` fields are approximate, with typical error under 2%: `distinct_conversation_count`, `distinct_projects_used_count`, `distinct_shared_artifacts_viewed_count`, `distinct_skills_used_count`, `distinct_connectors_used_count` and `distinct_files_uploaded_count`. The same six come back null on aggregated rows, such as those produced by `group_by[]=rbac_group_id`, wherever a distinct count cannot be computed. He labels those columns as estimates and has the dashboard treat null as unavailable, not as zero.